In the Anthropic TypeScript SDK (`@anthropic-ai/sdk`), the `file` parameter of `client.files.upload()`, like other request parameters that correspond to file uploads, accepts four kinds of value. It takes a `File`, a `Response` returned by the built-in `fetch`, an `fs.ReadStream`, or whatever the SDK's `toFile` helper returns. The `Response` form lets the result of a fetch call go straight into the upload:

```typescript
import Anthropic from "@anthropic-ai/sdk";

const client = new Anthropic();

await client.files.upload({
  file: await fetch("https://somesite/file")
});
```